Before every sales demo, a crowdfunding platform fills its staging site with made-up campaigns written by Claude. Those hundreds of throwaway requests bury the few traces the team cares about, which come from the campaign editor. A developer has been filtering them out by hand in the viewer.

The Anthropic PHP SDK controls this per client. The `Anthropic\Client` constructor has an `openTelemetry` named argument that takes one of two forms: an options array, with keys such as `tracerProvider` and `traces`, or the value `false`, which turns spans (the timed records of each call) off for that client.

```php
// Campaign editor: options array.
$client = new Client(
    openTelemetry: ['tracerProvider' => $tracerProvider, 'traces' => ['contentMode' => 'content']],
);

// Demo-data generator: no spans.
$quietClient = new Client(openTelemetry: false);
```

The demo generator uses `$quietClient`, while the editor keeps its traced client.